**Agent Proxy and the Claude Tag Linear connector**

The Agent Proxy is the component that supplies the credential for Claude Tag's Linear connector. It injects the Linear API key at the network boundary, which lies outside the sandbox. The key in question is the one an admin enters as "Claude's API key" when connecting Linear, and it is used for calls to Linear's HTTP API at `api.linear.app`.